**Q: "The last run failed." on my Claude Code scheduled task. How do I open that session to see what went wrong?**

You can't, because a run marked "The last run failed." has no session to open. The next step is to click **Run now** to try again, or to wait for the next run.

The same advice covers another warning under **History** for cloud scheduled tasks: "The last run didn't start because of a problem that's usually temporary." Click **Run now** or wait for the next run. Both warnings clear once a later run starts. If you retry repeatedly, note that **Run now** counts toward a limit of 30 per hour for each task, shared with API fires and setting a one-off task to run again.